Shop Pay, Shopify's wallet, is available only in Claude Duet, where it pays for purchases that the user approves. Claude Duet is a research preview, and it is limited to Pro and Max plans in the US. For now, Shop Pay isn't available in Claude, Cowork, or Claude Code, so it can't be connected or used for payment in any of those three products.